A later reader who sees a timestamp with no warning attached tends to assume it could be backfilled. To prevent that, the `supplier-escape-to-alternate-source` skill in Anthropic's Claude for Manufacturing plugin instructs Claude to print a line next to one stamp in the chain's output, on each run, saying "this cannot be reconstructed afterwards." The skill singles out this stamp as the one that gets dropped and the only unrecoverable one of its three. It records when a defect was flagged as supplier-caused and is named `determination_made_at`.